**Who makes the environment, and who can check it**

A developer building an invoice-matching agent for a catering business is ready to test. The session form on her company's self-hosted Claude Managed Agents server asks her to select an environment, and none of those listed was made for her project. She also can't tell which ones have anything behind them to run tools.

Both questions go to an administrator. On a self-hosted server, administrators create environments. They can also open an environment in the console, the webpage served at the server's API address, and view its workers on the **Workers** tab.

Workers matter because a blank agent's built-in tools, such as `bash`, run on them. She asks the administrator to create an environment, or name an existing one, and to confirm on the **Workers** tab that it has a worker.